**A one-off cleanup from the terminal**

Lucía, a solo developer, finished testing a prototype agent and has one leftover store of test credentials. Writing a program for a single action seems excessive, and she already has a shell open with her API key exported.

That store is a vault, and the Claude API's beta Archive a Vault endpoint can be called directly with curl. She sets `VAULT_ID` to the vault's unique identifier and runs:

```bash
curl https://api.anthropic.com/v1/vaults/$VAULT_ID/archive \
    -X POST \
    -H 'Content-Length: 0' \
    -H 'anthropic-version: 2026-10-21' \
    -H 'anthropic-beta: managed-agents-2026-04-01' \
    -H "Authorization: Bearer $ANTHROPIC_API_KEY"
```

The request has an empty body, which `Content-Length: 0` declares, and `-X POST` sets the method. Her key travels as a bearer token in the `Authorization` header. A successful call returns status 200 with the vault as a `BetaManagedAgentsVault` object.